**Zoom Canvas on the Claude Marketplace: An Overview**

Zoom Canvas appears on the Claude marketplace at claude.com/marketplace/plugins/zoom-canvas, under the tagline "Create, organize, and share files effortlessly." The listing's central claim is that a user who connects Zoom Canvas to Claude can create, find, edit and share documents without leaving the conversation.

The listing describes two groups of capabilities. The first concerns writing. Once the connection is made, users can turn ideas into drafts, refine content based on comments, and preview updates right in the chat.

Structure and access make up the second group. According to the listing, Claude can also manage data tables, organize files and pages, add collaborators, adjust sharing permissions and transfer ownership. These five abilities extend the connection from the text of a document to the way that documents are arranged and shared.

For the method of use, the listing tells users to "just describe what you need and keep work moving." It marks out the range of intended work with two examples, updating project plans and sharing team content. The first example lines up with the editing abilities, and the second lines up with the abilities for collaborators and permissions.